Lena archives architecture walkthroughs for a construction firm. Her Windows capture code was written for webcams and assumes every frame has the same size and arrives at a steady pace, and she wonders whether that holds when an architect shares a drawing window and drags its corner.

It does not, according to the Zoom plugin's Windows Meeting SDK guide in anthropics/knowledge-work-plugins. Screen share resolution can change dynamically, for example on a window resize. The share frame rate varies with the content and is typically lower than video. Video capture, by contrast, has a fixed camera resolution and a consistent 30fps frame rate. The guide's renderer delegate reads the dimensions of each frame as it arrives so it can check for a resolution change:

```cpp
unsigned int width = data->GetStreamWidth();
unsigned int height = data->GetStreamHeight();
```